An engineering lead whose company manages Claude through the Claude Platform may want a daily report of commits and pull requests made with Claude Code, along with session counts and tool usage for each person. The credential for that report is a Console Admin API key (`sk-ant-admin01-...`), and an organization admin has to create it at https://platform.claude.com/keys/admin-keys. With the key in hand, the lead's script calls the Claude Code Analytics API, which belongs to the Admin API and returns those productivity metrics.